To reach Microsoft Foundry, the Claude Code CLI constructs an endpoint URL out of the Azure resource name it is given. A mistyped name, or placeholder text left in place of the real one, therefore leads Claude Code to a host with no existence, and the first prompt ends in connection errors that repeat. The resource name used to build that URL comes from the environment variable `ANTHROPIC_FOUNDRY_RESOURCE`.